A project running on `claude-mythos-preview` can get type-safe tool parameters from the Claude API, and so can one on `claude-mythos-5`, `claude-mythos-5-1` or `claude-mythos-5-2`. The same holds for the Fable models `claude-fable-5`, `claude-fable-5-1` and `claude-fable-5-2`. All of these appear among the supported models for strict tool use, the stable feature that a developer enables by adding `strict: true` to a tool definition.